**I reuse one helper for both channel instructions and Bundle instructions in Claude Tag. Sending a few spaces clears one and errors on the other. Bug?**

That's expected, because the two accept different values. For a Slack channel's or workspace's own instructions, text with no visible character clears them. For a Bundle's instructions, non-empty text with no visible character gets a `400` from Update Bundle; clear those with an empty string.

They're also separate when you read them. A Bundle's instructions never show up in a channel's or workspace's settings, not even when you read what applies in a channel. Split the helper's logic by which kind it's writing. This covers the Claude Tag API, in beta for Claude Enterprise organizations only.